Claude Duet (research preview) is a separate app from the Claude app, but the Claude inside the two apps is the same. Claude Duet, a proactive agent that a person messages like a coworker, runs on that person's Claude account. As a result, it has access to the memory, skills and connectors that the person has already set up in Claude.